**`error.details.credential_id` in a `credential_already_exists` response**

`error.details.credential_id` identifies the Bundle credential that already has your hosts and path prefixes when the Claude Tag API (beta, Claude Enterprise only) returns `credential_already_exists` with status `409`. Unless you were resending a request to add a credential, read that credential before you change it. It might hold a secret that someone else stored, and you can't restore that secret. When the refused request was an update, the credential you were updating keeps its old hosts and paths.